You have a PEM private key and want a self-hosted Claude Managed Agents server to sign agent tokens with it. If the key is a file that the server can read, give its path in `agent_identity.key_file` (`CMA_AGENT_IDENTITY__KEY_FILE`). If it is stored in your secret manager, give the secret's name, minus the `secret_store.prefix` portion, in `agent_identity.key_secret` (`CMA_AGENT_IDENTITY__KEY_SECRET`). Don't configure both, and don't combine either with `kms_key`, the key management service option: the server needs one key location only.